**Reaching deeply nested subdomains with one Claude Tag host**

A host several levels down, like `a.b.c.example.com`, doesn't need its own item in a domain entry of a Claude Tag Bundle. One wildcard, `*.example.com`, covers hosts under the domain however deep they sit. The bare domain is the exception, so an entry meant to include it lists `example.com` as well, which matches only itself. The Claude Tag API is in beta for Claude Enterprise organizations only.

```json
{"match": {"hosts": ["example.com", "*.example.com"]}, "action": {"type": "block"}}
```